To learn whether one Claude feature is supported through your Google Cloud project, locate its page from the Features overview and look for your offering by name: Claude Models on Google Cloud (Anthropic managed) or Claude Models on Google Cloud (Google managed). The supporting offerings are listed under **Availability**. Each offering's own page also covers feature support.